Programmatic tool calling on the Claude API, the feature that lets Claude call a developer's tools from code, is built on the code execution infrastructure and uses the same sandbox containers. Its data retention follows from that design: container data, including execution artifacts and outputs, is retained for up to 30 days.